A nightly inventory script for a car-rental booking assistant cannot enumerate the company's workspaces on Claude Platform on AWS. Its IAM policy does allow `aws-external-anthropic:ListWorkspaces`, but the developer set the statement's `Resource` to the production workspace's ARN, as he did for the inference actions.

The resource is the cause. `aws-external-anthropic:ListWorkspaces` and `aws-external-anthropic:CreateWorkspace` are account-scoped operations, meaning they apply to the account and not to one workspace. Specifying a workspace ARN on them has no effect, so they must be granted with `Resource: "*"`. He leaves the workspace-scoped statement for inference in place and adds a separate one:

```json
{
  "Effect": "Allow",
  "Action": "aws-external-anthropic:ListWorkspaces",
  "Resource": "*"
}
```

A role that creates workspaces needs the same treatment for `CreateWorkspace`. Even `aws-external-anthropic:*` does not grant these two actions when it is limited to a workspace ARN, because the ARN constraint silently filters them out.